JetBrains ran internal benchmarks that, according to Anthropic's customer case study on the company, consistently showed superior performance by Claude in three kinds of task: code generation, documentation and refactoring. The case study names no model version for this result. These benchmarks were one of three factors that led JetBrains toward integrating Claude Agent into its IDEs. The other two were developer demand for an open AI ecosystem and the traction Claude Code gained as a leading standalone agent.